Omar, a finance systems engineer, wrote a script that raises an employee's monthly Claude allowance whenever a manager signs off. The new amounts apply, yet the employees' asks still sit in the queue as unanswered. His script calls the Claude Enterprise Admin API (public beta, Enterprise plans with usage credits enabled) like this:

```bash
curl -X POST "https://api.anthropic.com/v1/organizations/spend_limits" \
-H "x-api-key: $ANTHROPIC_ADMIN_KEY" \
-H "content-type: application/json" \
-d '{"scope": {"type": "user", "user_id": "user_01AbCdEfGh"}, "amount": "75000"}'
```

Setting a spend limit directly this way does not transition a pending spend limit increase request. To resolve the request, Omar should call `POST /v1/organizations/spend_limit_increase_requests/{id}/approve` instead. Approving writes the same per-user spend limit row that `POST /v1/organizations/spend_limits` writes, so the member gets the new limit and the request is resolved by one call. Both endpoints need a key with the `write:spend_limits` scope.